# Troubleshooting: a Claude Code plugin changed although updates were turned off

**Symptom.** An administrator meant to freeze plugins across the organization, yet a developer's machine has a newer version of one of them.

**Check 1: the managed `env` block.** Plugin auto-update is turned off for every marketplace by one variable in managed settings, the policy that every machine in the organization reads:

```json
{
  "env": {
    "DISABLE_AUTOUPDATER": "1"
  }
}
```

This variable also stops Claude Code from updating itself.

**Check 2: an override beside it.** If the block also contains `"FORCE_AUTOUPDATE_PLUGINS": "1"`, plugins keep auto-updating. That pairing is meant for fleets that want to stop Claude Code's own updates while plugin updates continue. Remove the line when the goal is to hold plugins still.

**Check 3: the plugin's source type.** Plugins with a `command` source fall outside `DISABLE_AUTOUPDATER`. For each such plugin that is enabled, Claude Code runs the command again in every session and installs the output if it differs from before. A `command` plugin can therefore change on a machine where the variable is set correctly.

**Seeing what the fleet runs.** Claude Code emits two OpenTelemetry events about plugins. At session start, `claude_code.plugin_loaded` is recorded for each enabled plugin. Installs, such as those made through the `/plugin` command, are recorded by `claude_code.plugin_installed`. If the names of third-party plugins and marketplaces are redacted or missing in the telemetry backend, that is the default for both events. Setting `OTEL_LOG_TOOL_DETAILS=1` makes the names appear.